**Access from Spain, Italy, the Balkans and their neighbors**

Anyone in Spain, Portugal, Italy, Greece or Malta is in a country where Anthropic's assistant can be used. That is also true in Serbia, Croatia, Slovenia, Montenegro, Albania, North Macedonia, and Bosnia and Herzegovina, and in Andorra, San Marino and Vatican City. Cyprus is covered under the entry "Republic of Cyprus". The Claude Help Center article "Where can I access Claude?" lists all of these as places with access to Claude.